# Briefing: resolVI in the bio-research plugin's scvi-tools skill

**What it is.** resolVI is a semi-supervised scvi-tools method for spatial transcriptomics. Working directly from spatial data, it learns which cell type to assign and learns spatially-aware representations. Initial cell type predictions, such as those from a reference, are an optional input.

**Where it lives.** The class is `scvi.external.RESOLVI`. The scvi-tools skill in Anthropic's bio-research plugin points out that it belongs to `scvi.external` and not to `scvi.model`.

**Gene selection.** Ahead of training, the skill picks 4000 highly variable genes (HVGs) from the `counts` layer with scanpy's `seurat_v3` flavor and keeps only those genes.

```python
sc.pp.highly_variable_genes(
    adata,
    n_top_genes=4000,
    flavor="seurat_v3",
    layer="counts"
)
adata = adata[:, adata.var['highly_variable']].copy()
```

**Training.** Setup names `predicted_celltype` as the column of initial predictions. Passing `semisupervised=True` makes the model use those labels, and training runs with `max_epochs=50`.

```python
scvi.external.RESOLVI.setup_anndata(adata, labels_key="predicted_celltype", layer="counts")
model = scvi.external.RESOLVI(adata, semisupervised=True)
model.train(max_epochs=50)
```

**Output.** The trained model's `predict` method gives refined cell type predictions. The `soft` argument sets their form: `True` for probabilities, `False` for labels. The skill saves the labels as `resolvi_celltype` and maps them with squidpy.

```python
cell_type_probs = model.predict(adata, num_samples=3, soft=True)
cell_type_labels = model.predict(adata, num_samples=3, soft=False)
adata.obs["resolvi_celltype"] = cell_type_labels
sq.pl.spatial_scatter(adata, color="resolvi_celltype")
```